The Organization Admin handles the Claude Console side of Enterprise Frontier Safeguards (EFS, beta) on Claude Platform on AWS. This person connects the bucket, turns EFS on for each workspace, and attaches a key if one is used. A cloud admin contributes by running the Claude Console's setup file for Amazon S3, which creates the bucket and a key and gives Anthropic access. After setup, your reviewers review Safety Cases.